**The `user` field on project document responses (Claude Compliance API)**

The `user` field appears in both `DocumentRetrieveResponse` and `DocumentMetadataResponse`, two project document objects in the Claude Compliance API. It describes the document's creator:

```
user: object or null
  id: string
  email_address: string
```

Here `id` is the user identifier, a tagged ID, and `email_address` is the user's email address. The field is null in two cases: the creator's account has been deleted, or the creator is no longer a member of an organization the key may read.